Selin, a procurement officer, opens a supplier's email and then the Claude pane in her desktop Outlook. A screen titled "Can't check this email's label" appears with the text "This Outlook client doesn't support Microsoft Graph sign-in". She has selected Try again five times and is hunting for the skip button that a friend at another company described.

Claude for Outlook shows this screen when the organization requires a sensitivity label check and the Outlook client cannot run it. The button her friend meant is "Continue without mailbox access", which appears on the setup screen but not on this one. Try again will not help either.

To use Claude on that email, Selin has to update Outlook or use Outlook on the web. She opens the same message in Outlook on the web and asks IT to update her desktop client.